**`claude --version` and Claude Code changes**

The command `claude --version` shows which version of Claude Code you are running.

```bash
claude --version
```

It is worth checking because Claude Code receives regular updates that may change how features work, and cost reporting is among the things that can change. Questions about billing on your account are a separate matter and go to Anthropic support.